Outcome kickoff and conversational kickoff are the two ways of starting a Claude Managed Agents job. The outcome is the default when the job yields one checkable deliverable, such as an artifact, a report, a PR or a dataset; the harness grades the work against a rubric and iterates on it. The conversational form is for interactive jobs, like a chat surface or human-in-the-loop steering, and for agents that answer a stream of questions or requests, where no outcome is set per answer.